**Q: Can I use the Claude API to control which members one of our organization's plugins is for, say just one group instead of everybody?**

Yes, through installation settings, which say which members an organization-owned Plugin is for. The Claude API has three beta endpoints for them:

```
GET    /v1/organizations/plugins/{plugin_id}/installation_settings
POST   /v1/organizations/plugins/{plugin_id}/installation_settings/{target}
DELETE /v1/organizations/plugins/{plugin_id}/installation_settings/{target}
```

The `GET` lists the Plugin's installation settings, most recently created first. The `POST` sets or changes the setting for the whole organization or for one RBAC (role-based access control) Group. The `DELETE` removes the Plugin's own installation setting, again either for the whole organization or for one RBAC Group.